Wasted time on incomplete work, low-quality outputs and rework are the three costs that follow when a research task starts without the inputs it needs. To avoid them, Claude is told to check a task's inputs every time, before any work on that task begins. This instruction comes from initiating-coverage, a five-task skill for writing first-time coverage reports on a company, which Anthropic publishes in the equity-research plugin of its anthropics/financial-services repository on GitHub.